**Review checklist: what srt's Windows egress fence stops and what it misses**

Anthropic Sandbox Runtime (srt) runs sandboxed commands on Windows (alpha) as the `srt-sandbox` account and fences that account with Windows Filtering Platform (WFP) filters. The fence works by identity: it blocks the identities it can name and lets everything else through.

**Stopped**

- A direct connection from the sandboxed process is blocked at the kernel, even after the process strips its proxy environment. The only route to the internet for connections it makes itself is the JS HTTP/SOCKS5 proxies listening in the proxy port range.

**Unrestricted on purpose**

- Every other process on the machine is left alone, because the BLOCK filter is keyed on `srt-sandbox` and nothing else.

**Not matched**

- A thread that swaps tokens first is not recognised as `srt-sandbox`. The filtering engine assigns a connect to whichever token was in effect when the socket was created, so another token put on the thread before that moment escapes the match. Two gaps exist for tokens that a sandboxed process can put on a thread.
- Traffic that a system service carries on the process's behalf falls outside the filters.

**What the startup probe shows**

- `initialize()` probes the fence each session. Among its connects are one made while impersonating the anonymous token and one made under a deny-only copy of its token. These are not fenced, and srt reports them without refusing to start.
- When loopback is open, the probe sends the connects that must be blocked to the one loopback port that remains blocked. It also requires one further connect to succeed, aimed at a loopback listener that the library binds for the probe.